# Questions and answers: usage caps in Claude Tag

Claude Tag is Claude in Slack, used in channels and DMs. These answers cover its usage warnings and extra usage limits.

**Whose usage does a one-to-one DM count against?**
Yours, because it is billed to your seat. If your own extra usage limit is the cap, Claude posts "You've reached your individual extra usage limit, so I couldn't finish this turn."

**Can the organization's extra usage limit stop a DM too?**
Yes. It can be the cap in a DM or in a channel. When that limit, and not a Claude Tag spend limit, is what usage hit, the message is "Your organization has reached its extra usage spend limit, so I couldn't finish this turn."

**How is an extra usage limit cleared?**
The individual and organization limits share two remedies. A claude.ai organization owner can raise the limit in the claude.ai admin settings under **Usage**, or you can wait until it resets at the start of the next usage period.

**Is there any advance warning?**
For the Claude Tag spend limit, which an admin sets, Claude can post one before the limit is reached. It starts "Heads up — your organization has used *N*% of its monthly Claude Tag spend limit." for the organization limit, or "Heads up — this channel has used *N*% of its monthly Claude Tag spend limit." for a channel limit.

**How does the interrupted work resume?**
Go back to the same Slack thread and mention Claude there. That retry applies after a Claude Tag spend limit or an extra usage limit is raised, or after the usage period resets.